**Q: I'm new to Zoom integrations. If I want to try the full WebSocket sample from the Zoom plugin, what packages and credentials do I need?**

The complete example in the Zoom plugin's WebSocket connection reference (partner-built, in Anthropic's knowledge-work-plugins repository) is a JavaScript class named `ZoomWebSocketClient`. It requires two packages: `ws` for the socket and `axios` for the token request. The constructor takes four settings, `accountId`, `clientId`, `clientSecret` and `subscriptionId`, and the sample reads each from an environment variable:

```javascript
const WebSocket = require('ws');
const axios = require('axios');

const client = new ZoomWebSocketClient({
  accountId: process.env.ZOOM_ACCOUNT_ID,
  clientId: process.env.ZOOM_CLIENT_ID,
  clientSecret: process.env.ZOOM_CLIENT_SECRET,
  subscriptionId: process.env.ZOOM_SUBSCRIPTION_ID
});
```

The first three values are used to obtain a Server-to-Server OAuth access token. The subscription ID is your WebSocket subscription ID from Marketplace, and it goes into the connection URL.